**Q: My Claude Managed Agents agent does research on the web, and I'd like it to stick to certain sites. What do I set, and can anything else affect what it reaches?**

Use `allowed_domains` and `blocked_domains`, which restrict web search and web fetch in Claude Managed Agents. Both come with rules and with validation errors, so read the rules before you fill in either one.

Those two are not the whole picture. In a session, `allowed_hosts` also applies, and so do your organization's Console web settings. When web access doesn't behave as you expect, check all of them. The page `https://platform.claude.com/docs/en/managed-agents/tools-web-restrictions.md` explains how they apply in a session and covers mid-session changes.